"The call just dropped with an error," reports a warehouse supervisor who was speaking to Claude hands-free. The developer behind the furniture company's prompt filter finds a deny in the logs, complete with a carefully written explanation that the supervisor never saw.

That matches how Inference hooks work in voice mode. The feature sends a Claude Enterprise organization's governed requests to its AI security server for an allow or deny verdict, and voice prompts and tool calls are sent too. When the endpoint denies a request in voice mode, the call usually ends with a general error message, and the deny reason isn't shown. Voice users need to hear about the rules some other way.

There is also a coverage gap: a small share of voice tool calls isn't sent to the endpoint, so Inference hooks shouldn't be the only control for voice.